Failure handling for dreams needs a fallback branch, because the documented error types do not cover every value that can appear. Dreams, in research preview within Claude Managed Agents, curate an agent's memory store asynchronously through a pipeline. If that pipeline goes on longer than its runtime budget allows, the dream's `error.type` reads `timeout`. If the pipeline breaks in a way that has no classification, the field reads `internal_error`.